**Incident review: empty summaries in a Java service after a model change**

**What happened.** A Java service summarizes meeting notes through the Claude API. Its requests never set the `thinking` parameter. It ran on Claude Opus 4.6 and was switched to a Claude 5 model. Afterward, some summaries came back blank and others ended mid-sentence.

**Cause one: the default changed.** Leaving out `thinking` means different things on different models. On Claude 5 and later models, and on Claude Mythos Preview, thinking is on when the parameter is absent. On every other model, Claude Opus 4.6 included, it is off. After the switch, responses could open with `thinking` blocks. The service took whichever content block came first as the summary text, so it sometimes picked up a thinking block instead.

**Cause two: the output cap was shared.** The team had set `maxTokens` (the Java SDK's name for `max_tokens`) to fit a short summary. That parameter limits everything a request outputs, thinking plus response text. Once thinking consumed part of the allowance, some responses hit the cap and ended with `stop_reason: "max_tokens"`.

**Fixes applied.**

1. Content blocks are now chosen by their `type`, never by their index in the list.
2. `maxTokens` was raised to leave room for both thinking and the summary. It still serves as the hard ceiling on what thinking can cost per request.
3. Responses with `stop_reason: "max_tokens"` are flagged as incomplete.

**Open question.** An engineer proposed turning thinking off. Whether a model allows that, and at which effort levels, differs from model to model, so the team will check support for its specific model before relying on it.

**Note for sibling services.** PHP also uses `maxTokens`. C# and Go use `MaxTokens`, and name the thinking parameter `Thinking`.